**Free Claude account. Any support at all?**

Some, yes. Free Claude users get all of the help documentation, access to Fin (Anthropic's AI support bot), and support with deleting an account in cases where self-serve deletion is unavailable.

To use it, log in to your Claude.ai account, click your initials or name in the lower left corner, and select "Get help." The support messenger that opens lets you search help resources or chat with Fin. Further assistance from the human Product Support team is part of full support access, which goes to Pro and Max plans, Team and Enterprise plan owners, and Console Admins.